Yuki is adding retry logic to an MCP client for a desktop assistant. Her first draft resends the tool call the moment a server replies that the call isn't finished, so the user never sees the server's question.

Model Context Protocol proposal SEP-2322 (Multi Round-Trip Requests, created 2026-02-03) calls that reply an `InputRequiredResult`, and the client's next step depends on one field, `inputRequests`, which lists what the server needs.

When `inputRequests` is present, the client MUST construct the requested input before retrying the original request. For an elicitation, Yuki's app prompts the user and sends the answer under the same key:

```json
"inputResponses": {
  "resolution": {
    "action": "accept",
    "content": { "resolution": "Duplicate" }
  }
}
```

When the result has no `inputRequests` field, as when a busy server sheds load, there is nothing to gather and the client MAY retry the original request immediately.